**Length ceilings in `auth` for type `wag`**

Three `auth` fields have length ceilings when a Claude Managed Agents vault credential has `type` set to `wag`, the type for workload authorization grants (beta, available by request). `mcp_server_url`, the MCP server's address, may run to 2,047 characters. `scope`, the optional space-separated OAuth scopes, stops at 512 characters and also at 16 values. `aud_tenant`, the optional identifier of your account on the authorization server, is capped at 256 characters.